**Design note: limits to allow for when building on the compliance activity feed**

This note covers a reporting job that reads the Compliance API endpoint GET `/v1/compliance/activities`. Several activity types do not map one-to-one onto user actions, and the job must not present their counts as totals.

*Claude Code feedback and files are partial.* `ccr_session_feedback_submitted` appears when a user sends Anthropic feedback on a session along with part of its transcript or the ID of a model response in it. `ccr_session_file_added` appears when a user adds a file to a session. Some feedback reports and some added files produce no activity, so both figures are labeled as recorded events only.

*Export counts can run high or low.* `claude_artifact_exported` covers a person exporting a Claude Docs document from its page on claude.ai, saving a file from an artifact's page, or sending a Claude Docs, Sheets or Slides file to Google Drive. It also covers exports that Claude or an artifact's code performs through the Claude Docs connector. A single export may yield several activities, while some exports by an artifact's code yield none.

*Folder moves hide nested moves.* `claude_artifact_folder_created` marks a new folder for artifacts. `claude_artifact_folder_moved` marks a folder going into, out of or between other folders. Its contents travel with it but get no move records of their own, so the job has to relocate nested artifacts and folders in its own model.

*Message content is absent.* `ccr_cross_session_message_accepted` shows that a message from one of a user's Claude Code cloud sessions was accepted into another session of that user which requires a trusted device. Cloud sessions have no device, so the server checked that the sending session requires a trusted device too. The text is never part of the record.